**If an Anthropic employee opens one of our prompts, do we ever find out, or does that stay internal to Anthropic?**

You get a record, provided Access Transparency is on and covers the data in question. Access Transparency is the Claude Platform feature that logs each occasion on which someone at Anthropic views your organization's data. Every such record is delivered as an `anthropic_access` event in the Activity Feed of the Compliance API, so that feed is where to look.

Keep its limits in mind. Access Transparency doesn't cover every piece of data in your organization, and only access within its coverage produces an event. Automated safety monitoring, in which no person sees your content, generates no `anthropic_access` event either.